The `callout` block in `lesson.json`, the file that fixes a lesson package's content in the `k12-lesson-plan-creation` skill (GitHub repository anthropics/k12-teacher-skills), takes a `kind` chosen by what the content is. `special` is for the one anchoring fact per artifact, the target standard, typically used once. `student-task` is for any task students do: the anchor task, the exit ticket prompt, or a practice problem shown in the plan. `teacher-note` is for an aside the teacher reads but does not say aloud, such as "don't resolve yet", conferring moves or a watch-for.

```
{type: callout, kind: special|student-task|teacher-note|student-note, label, text}
```